At the end of each term, Hana, a university course coordinator, wants a script that looks up one item in Zoom Clips, saves a copy to her course folder, and then removes it from Zoom. Three actions are involved, and she needs the permission for each.

Anthropic's knowledge-work-plugins repository includes a Zoom plugin whose granular scopes reference maps these single-clip operations to OAuth scopes, the permission strings an app requests. Getting a clip uses `clips:read:clip`. Downloading it takes a different read scope, `clips:read:download_clip`. Deleting it uses `clips:delete:clip`, and the reference labels that endpoint "Delete a clip(soft delete)", so the removal is a soft delete. Each of the three also has an `:admin` variant: `clips:read:clip:admin`, `clips:read:download_clip:admin` and `clips:delete:clip:admin`. Hana's script needs one scope from each pair.